When a Claude API web tool definition says nothing about who may call it, the tool version decides. A `_20260209` web search or web fetch tool is then callable only from a code execution container, whereas an earlier version is called by Claude itself. A developer can override this to permit direct calls, container calls, or the two together, using values such as `"direct"` and `"code_execution_20260120"`. The field that takes them is `allowed_callers`.